The `strtab` map deduplicates the data embedded in a hillclimb `report.html`, the eval report produced by Claude Platform's hillclimb tooling.

```ts
strtab?: { [key]: string },
```

A string qualifies when it is at least 1 KB long and repeats across transcripts. It is then stored once in the map, and its occurrences become the reference `"\u0001S:<key>"`. The script `hc-adapt.js` resolves those references at load. The map belongs to the embed alone and is never written to `state.json`.